# Ask the platform team: "My plugin is only skills and commands. Why isn't it `contained`?"

*My team uploads a plugin to our Claude Enterprise organization through the Plugins API. It has no MCP server and no CLI, yet the new version shows `reach: privileged`.*

The `reach` field is assigned in a fixed order. A version with an MCP server, a CLI, or something counted as one is `remote`. Failing that, it is `privileged` when it meets a privileged condition or the server cannot rule one out. Only what remains is `contained`, typically skills, commands, and agents with no file that meets a condition.

Five conditions concern declarations: a hook of any type, a monitor, an LSP server, a workflow, or settings applied to the member's app. If you have none of those, inspect your Markdown.

First, search the frontmatter of every Markdown file, not only skills and commands, for `allowed-tools`, which pre-approves tools. An empty value is harmless to the rating. So is one made up solely of `AskUserQuestion`, `TodoWrite`, or `ToolSearch`. Any other tool in the value meets the condition.

Second, read below the frontmatter of each skill and command for shell-command syntax. Claude Code can run such a command ahead of sending the text to Claude. Text that becomes a command once an argument or plugin option is filled in is treated the same way.

Third, consider whether a `SKILL.md` or command file was unreadable. Under today's rules that rules out `contained`. The version reads `null` or `privileged`, or `remote` if it declares an MCP server or a CLI.

The rating matters because these items run or take effect where the member's session runs, which can be a member's own computer. Some can also send data elsewhere, such as a hook that posts to a URL.